# Design note: how long a credential stays on an SSH host in Claude Desktop remote sessions

The Claude Code engine in a Claude Desktop SSH remote session idles on the host after it finishes a turn, and it holds on to any credential that Claude Desktop passed. These events end an idle engine:

* The session is archived or deleted by the user, or removed by automatic deletion that the administrator turned on for SSH sessions. Each of these needs Claude Desktop to be connected to the host.
* Claude Desktop ends the engine to start a fresh one, or after some configuration changes.
* Claude Desktop replaces the host's remote server.
* The host restarts, or someone ends the engine's process.
* On Linux or macOS, 30 days go by without Claude Desktop connecting to the remote server (version 1.52386.0 or later). Linux hosts allow a shorter time to be set.

This matters when an administrator gives the engine a credential that outlives the turn, so that work can finish while the device sleeps or the app is closed. Doing so goes against the advice to prefer short-lived tokens. The engine keeps the credential on every host that `sshHostAllowlist` admits and where a user has started a session. Ending the engine doesn't disable a copy that someone took from the host: the copy works until the credential expires or is revoked at the provider or gateway. The longer credential also doesn't remove other disconnect effects, such as stopping at a permission prompt.

A static API key or bearer token, usable if the provider supports one on a remote host, works until the provider or gateway stops accepting it. All recipients of the same configuration share that key, so revoking it cuts off model requests for every one of them.